A head of communications has a meeting with her chief executive this afternoon about new positioning. A slide of bullet points will not show how the homepage would actually read, and a designer cannot turn around a mockup in time.

Zapier's Joe Stych described a Claude Cowork workflow for this in Anthropic's Zapier Q&A. Given the existing homepage and his product marketing guidance, Claude navigates to the live page in Chrome, identifies the core page modules, and generates a revised homepage aligned to the new positioning. It outputs an HTML mockup directly, with no manual rewrite or handoff across tools, and Stych can do other work while it runs. In the case he described, a shareable draft arrived in about 15 minutes. He shared it with Zapier's CMO and CEO for iteration, and it had enough fidelity to evaluate copy direction and page structure before deeper production work.